**Q: One of our modules reaches into `anthropic._legacy_response` for a type annotation. Which public name replaces it in version 1.x of the Python SDK?**

There are two replacements, and the client decides which one applies. In the `anthropic` Python SDK 1.x, imports and annotations of `anthropic._legacy_response.LegacyAPIResponse` become `anthropic.APIResponse` for values from a sync client and `anthropic.AsyncAPIResponse` for values from an async client such as `AsyncAnthropic`. These are the classes that `.with_raw_response` now returns.

```python
# 0.x
from anthropic._legacy_response import LegacyAPIResponse

# 1.x
from anthropic import APIResponse, AsyncAPIResponse
```

In 0.x one class covered both clients, so check each annotation against the client that produces its value.